### Thinking appeared in the middle of my tool loop

*Odd trace today. Claude called my search tool with no reasoning, did it again, then thought at length after the second result came back. I believed planning happened once, up front.*

That trace is normal for adaptive thinking on the Claude API, the mode enabled by setting `thinking` to `{"type": "adaptive"}`. Adaptive thinking starts over for every request, so Claude determines anew whether to think as the loop goes on. In a tool loop, thinking can come before the first tool call, after any tool result, or never. No round is the designated thinking round, so your loop code has to accept a response with a thinking block and a response without one at any step.